An IAM change request at a radio station is stuck in a queue, and the show-notes writer, a pod on Amazon EKS, needs to call the Claude API. Its developer asks whether the AWS token call can be avoided.

With Workload Identity Federation (WIF), which exchanges a signed identity token for Anthropic access, an EKS pod can use a projected service-account token. Kubernetes natively writes an OIDC-compatible token to disk inside the pod, and the Anthropic SDK reads it from a file path, so AWS Security Token Service (STS) is never called for it. This route takes two fewer AWS configuration steps than the STS one.

Limits apply. It works only inside a pod, whereas the recommended STS path covers Lambda, EC2, ECS and EKS. It also needs `kubectl` access to the cluster and a cluster with an IAM OIDC provider enabled.